**Skills in the Form.io plugin for Claude**

The Form.io plugin in the Claude marketplace includes these skills in its library:

- formio-actions
- formio-angular
- formio-angular-form
- formio-angular-resources
- formio-api
- formio-application

Three of them carry "angular" in their names and deal with the Angular framework. The others handle Form.io's server-side actions, its API reference, and the building of whole applications. The plugin bundles these skills together with the Formio MCP server.